Accountants who use a month-end reconciliation agent complain that the screen sits silent while it works. The developer's workaround is a spinner with canned messages, and she wants Claude itself to tell users what it is doing.

Anthropic treats this as a topic that differs by model, so the advice depends on which Claude model runs the agent. User-facing progress updates are listed in the prompting guides for Claude Fable 5.2 (also Claude Mythos 5.2), Claude Fable 5.1 (also Claude Mythos 5.1), Claude Sonnet 5.5, Claude Opus 5.5 and Claude Opus 5. Three other guides use related wording: the Claude Opus 5.6 guide lists progress updates, the Claude Sonnet 5.6 guide lists progress updates and reports, and the Claude Fable 5 guide lists long-run progress claims.

She opens the guide for her model before rewriting the system prompt.